**Q: How does the Anthropic Ruby SDK deal with naming clashes, such as an API field whose name Ruby already uses, or a header and a body param with the same name?**

Version 0.1.0-alpha.1 of the Anthropic Ruby SDK (anthropic-sdk-ruby), released on 2025-04-08, addressed both cases. It began renaming fields when they collide with Ruby internals, so such a field's Ruby name can differ from its API name. It also added support for query, header and body params that have identical names. A third change in that release concerned URLs: the SDK began escaping path params, the values inserted into a request's URL path.